# How to Start an Immersive Layout in a Zoom App

These steps follow the immersive-mode quick start in the Zoom plugin from Anthropic's knowledge-work-plugins repository. Immersive mode belongs to the Zoom Apps SDK Layers API.

**Step 1: Configure the SDK.** Import `zoomSdk` from `@zoom/appssdk` and declare the capabilities, with `version: '0.16'`.

```javascript
import zoomSdk from '@zoom/appssdk';

await zoomSdk.config({
  capabilities: [
    'getRunningContext',
    'runRenderingContext', 'closeRenderingContext',
    'drawParticipant', 'clearParticipant',
    'drawImage', 'clearImage',
    'drawWebView', 'clearWebView',
    'getMeetingParticipants', 'onParticipantChange',
    'postMessage', 'onMessage',
    'sendAppInvitationToAllParticipants',
    'onRenderedAppOpened'
  ],
  version: '0.16'
});
```

**Step 2: Enter immersive mode.** Call `zoomSdk.runRenderingContext({ view: 'immersive', defaultCutout: 'person' })`. A cutout is the shape of a participant's video, and `person` uses AI segmentation to remove backgrounds. The quick start associates Team with the person cutout and Presentation with rectangle.

**Step 3: Draw a background.** The `drawImage` method expects a standard JavaScript `ImageData` object, not base64. Paint on a canvas and read the pixels with `ctx.getImageData()`. Keep the returned `imageId`, because `clearImage()` needs it later.

```javascript
const canvas = document.createElement('canvas');
canvas.width = 1280;
canvas.height = 720;
const ctx = canvas.getContext('2d');
ctx.fillStyle = '#1a1a2e';
ctx.fillRect(0, 0, 1280, 720);
const imageData = ctx.getImageData(0, 0, 1280, 720);

const { imageId } = await zoomSdk.drawImage({
  imageData,
  x: 0, y: 0,
  zIndex: 0
});
```

**Step 4: Place participants.** Fetch them with `getMeetingParticipants()` and pass each `participantUUID` to `drawParticipant`. Any participant can be drawn in immersive mode. The optional `cutout` overrides the default from step 2. Avoid `participantId`, which is deprecated in favor of `participantUUID`.

```javascript
const { participants } = await zoomSdk.getMeetingParticipants();

await zoomSdk.drawParticipant({
  participantUUID: participants[0].participantUUID,
  x: 50, y: 100,
  width: 500, height: 400,
  zIndex: 1,
  cutout: 'person'
});
```

**Step 5: Exit.** Calling `zoomSdk.closeRenderingContext()` ends immersive mode.